The DocSend connector, which lets Claude work with Dropbox DocSend, has six tools for handling content. Their names are `upload_file_to_space`, `request_space_upload`, `move_space_content`, `rename_space_content`, `read_document` and `list_space_content`. Five of the six names refer to a Space, one of the DocSend objects that the connector lets Claude work with when the user has authorized it.